# How to extend an existing Compliance API export with the October 2026 betas

This guide is for a Claude Enterprise organization that already calls the Compliance API with a Compliance Access Key. Three beta additions widened what an export can contain.

**1. Expect more chats from the same endpoints.** On October 8, 2026, the chat endpoints began to return chats from the unified Claude experience too, in beta for Claude Enterprise organizations. The existing Compliance Access Key works for them. If the export script compares chat counts between runs, this change can explain a rise.

**2. Add Claude Docs documents.** The same day, the Compliance API gained the ability, in beta, to download Claude Docs documents as Word files.

**3. Add members' saved instructions.** From October 15, 2026, the API returned the text that each organization member saved in two places: **Instructions for Claude** in claude.ai and **Global instructions** in Cowork. The request is:

```http
GET /v1/compliance/organizations/{org_uuid}/user_preferences
```

Call it with the existing Compliance Access Key and the `read:compliance_user_data` scope. This endpoint was released in beta for Claude Enterprise organizations.

**4. Read empty instructions with care.** On January 5, 2027, the user preferences endpoint, still in beta, began to withhold some members' saved instructions. The change affected some members who were part of a domain claim or who started moving their personal account's data into an organization. Those members appear to have no instructions, even if they save new ones later, so an empty result does not prove that nothing was saved.